Midway through a quarter, a logistics company moves a claude.ai project from one cost center to another. The developer of its finance dashboard changes the project's label from `CC-2075` to `CC-4410` and is puzzled that the earlier spend still shows under the old code.

This is how project tags, a beta feature for Claude Enterprise organizations, count usage. A project tag pairs a tag key (a category such as `cost_code`) with a value (the code). Usage in a project counts toward the value that the project had when the usage occurred. Spend from before the change stays with `CC-2075`, and spend afterward goes to `CC-4410`.

A report grouped by a tag key also adds up every project that shares a value. If another project already has `cost_code` set to `CC-4410`, its usage and the moved project's later usage appear in one `CC-4410` total.